**I don't want to keep checking the Claude Console to see what our Workspace has spent. Could it just tell me when we hit a certain amount?**

An email notification does this. In the Claude Console, open the Workspaces page at platform.claude.com/settings/workspaces and select the Workspace you want to watch. A panel opens, where you click "Spend limits". Under Email notification, select "+ Add notification" to set up an email that is sent when the Workspace's spend reaches a specific amount. This option is separate from "Change limit" under Monthly limit in the same place, which sets a spend limit for the Workspace.